A customer asking what a fee on an invoice means and a customer demanding a refund for an incorrect charge are both writing about billing, yet their tickets get different labels. The first falls under Billing Inquiries and the second under Billing Disputes, while a ticket with no neat fit anywhere else goes to General Inquiries. Such boundaries are drawn by giving every category a brief list of the questions, requests, complaints or inquiries it covers. That is how the Claude Cookbook guide "Classification with Claude" (May 19, 2024) writes its category definitions.